**Reading the outcome of a finished MCP task**

A `tools/call` request that a Model Context Protocol (MCP) server turned into a task still delivers the same output that a synchronous reply would have contained; it just arrives later. Under the MCP Tasks extension, that output appears once the status is `completed`, in the task's `result` field. If execution ends with the status `failed`, the client finds a JSON-RPC error describing the problem in the task's `error` field.